**Q: I've been coding for years and have no interest in typing out setup files. Doesn't the learning-output-style plugin make you write all the boilerplate yourself as "practice"?**

It does not. Anthropic's learning-output-style plugin has Claude implement four categories directly, without requesting a contribution from you: boilerplate or repetitive code, obvious implementations with no meaningful choices, configuration or setup code, and simple CRUD operations. The plugin reserves its requests for decision points, such as business logic with multiple valid approaches or error handling strategies. Setup files fall under configuration or setup code, so the plugin's instructions leave those to Claude.